**Anthropic's open-source Cowork plugins**

Anthropic's open-source Cowork plugins are a starter collection released when plugin support came to Cowork. Each plugin bundles components such as skills, connectors, slash commands, and sub-agents, and all were built and used by Anthropic's own team. There were 11: Productivity, Enterprise search, Plugin Create/Customize, Sales, Finance, Data, Legal, Marketing, Customer support, Product management, and Biology research.